**Which of our keys gets attached to the workspace?**

*Q: I'm confused. We made an encryption key while setting up the bucket for customer-owned storage on Claude Platform. Is that the one I select for the workspace, or do I need another?*

You need another. A workspace that combines customer-owned storage with a customer-managed key (CMEK) has two separate keys, and you shouldn't use one key for both jobs.

The bucket's key is created together with the bucket and roles, and its job is to encrypt the bucket. The customer-managed key is created in your key management service (AWS KMS, Google Cloud KMS, or Azure Key Vault) and encrypts your data. Only the customer-managed key is attached to the workspace.